**The `nested` key on a Claude Approvals organization rule**

`nested` settles conflicts between an organization rule and a repository's own rules in Claude Approvals, which reads policy files to decide who has to approve a GitHub pull request and when Claude may approve it. The organization policy is the `.claude/approvals.yml` file kept in the config repository, and it acts as the parent of every repository's root policy file. For that reason `nested` behaves here as it does in any parent policy file. Set it on the organization's rule to `overwrite`, `inherit` or `bypass`.